**Eligible, with an exception for Covered Models**

Letting Claude decide how much to reason on a `/v1/messages` request is compatible with one of Claude Platform's data-retention options, though not without conditions. Models designated as Covered Models are subject to restrictions, so the answer depends on the model as well as on the feature. The feature is adaptive thinking, and its status under zero data retention, abbreviated ZDR, is eligible for that endpoint.